Promptable offerings, products built on Claude in which outside people prompt the model and receive open-ended responses, are not covered by the vendor's application for Enterprise Frontier Safeguards (EFS, in beta). Each customer needs to apply for EFS or for Legacy zero data retention (Legacy ZDR). The exception is a vendor that Anthropic lets check eligibility itself. A company whose software vendor asked it to apply follows "Apply from a vendor's link" instead of the standard application.